Three administrators at a game studio share one script, and one key, for refusing connectors that staff ask for. Dmitri wonders who will be recorded as having made each decision.

With the Claude API's Deny Connector Request endpoint, `POST /v1/organizations/connector_requests/{directory_connector_id}/deny`, the denial uses the calling API key as `resolved_by`. It also uses one new `resolution_id` for the denial, which covers every member waiting on that directory connector. Since the studio's key is shared, `resolved_by` is that key whichever administrator ran the script, so Dmitri has the script note the operator's name next to the `resolution_id`.

The key is an Admin API key with the `write:connector_requests` scope, sent with `anthropic-beta: ce-connectors-2026-09-16`. This beta Connectors API is limited to Claude Enterprise organizations and excludes Claude Platform (Claude Console) organizations and those with HIPAA readiness enabled.